**Q: Contextual ingestion from the Claude Cookbook: how do I start it, and can it go faster?**

Create the database, then call `load_data`. In the Claude Cookbook contextual retrieval guide (September 13, 2024), the Python `ContextualVectorDB` class asks Claude for a short context for each chunk before embedding it. A run looks like this:

```python
with open("data/codebase_chunks.json") as f:
    transformed_dataset = json.load(f)

contextual_db = ContextualVectorDB("my_contextual_db")
contextual_db.load_data(transformed_dataset, parallel_threads=5)
```

The `parallel_threads` argument sets how many chunks are contextualized at the same time. Raise it above 5 to finish sooner. Lower it if you're concerned about hitting your API rate limit.